**Reconnect in the Claude Code `/mcp` menu**

**Reconnect** is the option to select in Claude Code after fixing or editing a skill on an MCP server under test. The order matters. Restart the MCP server first. Then enter `/mcp` at the Claude Code prompt, select the server (for example **docs**), and select **Reconnect**. The same sequence applies whether the change repairs a failed size, checksum or header check or is an ordinary edit.

```text
/mcp
```